Code can wait until an agent's design has settled. With Claude Managed Agents (beta), the order of work can be to create the agent visually, test it, change its configuration, test again, and only then run it from an application through the API. The interactive part of that loop happens in the agent builder of the Claude Console, a beta feature that opens at platform.claude.com/workspaces/default/agents/create/.